**One store holds many chat sessions, and a request was flagged `foreign_prefix`. What did we do?**

You replayed a `thinking` block that belongs to another conversation. Preserved thinking on the Claude API ties each block's `signature` to the conversation that produced it. On a long conversation, a block from elsewhere is diagnosed as pattern `foreign_prefix` with kind `unrelated`.

On a short conversation the same mistake looks different: it reports kind `multiple` with pattern `system_and_tools_changed`, as an ordinary system-and-tools change would. Diffing a pair of requests won't help, since the block comes from a different conversation altogether.

Fix the session keying. Review how session keys are built and how your multiplexed store decides which messages belong to which conversation.